**We run both Claude Enterprise and Claude Platform. Does a customer-managed encryption key cover the same scope in each?**

No. Customer-managed encryption keys (CMEK) work at a different level in each product. On Claude Enterprise, the key applies to the whole organization, and you can add only one. There is no workspace to choose, because adding the key in claude.ai is what puts it to use.

Claude Platform splits the job. You add the key under **Encryption keys** on the Data retention page of the Claude Console and verify it. Attaching it to a workspace is a separate step that comes afterward.

The irreversible moment therefore differs too: it is adding the key on Claude Enterprise and attaching it on Claude Platform.